After topping up the spending limit on a grant-writing assistant, a nonprofit's developer flips every paused job in the interface back to "running". One job then sits there with no progress. Earlier that day, a staff member had interrupted it by hand.

Claude Managed Agents (beta) treats the two kinds of pause differently. When a session stopped at its budget has that budget raised above the consumed list cost, or removed, the work that the budget paused resumes. The session then emits one `workflow_run.status_running` event for each workflow run that the budget had paused. A workflow run that an interrupt paused is left out: it stays paused.

So the interface should update a job only when that run's `workflow_run.status_running` event shows up on the session's event stream. The run that the staff member stopped keeps its "paused" label, which is accurate.